An office manager at a property company finds that leasing agents, who only want conversations with Claude, get lost in the coding part of the app. She asks IT to decide which main areas the agents are offered in Claude Desktop on 3P (third-party).

Four keys in the Capabilities category of managed configuration are relevant. `chatTabEnabled` is named "Allow Chat" in the app, `isClaudeCodeForDesktopEnabled` is "Allow Code", and `desktopHome` is "Desktop home". The fourth is easy to miss because its key and label differ: `coworkTabEnabled` appears as "Allow tasks". For the confusion about coding, IT starts with `isClaudeCodeForDesktopEnabled`. Unless labeled otherwise, keys can be set in an MDM profile or the local configuration file, or returned from a bootstrap server. All four also work with Admin Console deployments.